On-demand compaction, part of the compaction beta in the Claude API, produces a conversation summary when the application asks for one. For Claude Opus 5.6, the request that asks for the summary is the one that needs the larger `max_tokens`: 16,000 at minimum, or 64,000 with a streamed response at `xhigh` or `max` effort. The application should also include logic for a response that arrives with no summary. Threshold-based compaction follows a different rule, since there the limit goes on every request that turns compaction on.